The Monitor tool became part of Claude Code with version 2.1.98, which was released on April 9, 2026. Its stated job was streaming events from background scripts, meaning scripts that run in the background. Running `claude --version` prints the installed version of Claude Code, which can be compared with 2.1.98, the release that introduced Monitor.